**Fallback models matched to the refusal category**

Refusals on the Claude API fall into categories, and Anthropic recommends fallback models by category. A request can have those recommendations applied through server-side fallback, a feature that was in beta when this option appeared on July 24, 2026. The request has to send the `server-side-fallback-2026-07-01` beta header to use it. The option is a mode of the `fallbacks` parameter called `"default"`.